**Printing a Claude reply from Bedrock in a C# app**

Getting text from Claude Opus 4.6 on Amazon Bedrock in C# involves building a `MessageCreateParams`, passing it to `client.Messages.Create`, and joining the `TextBlock` values in the response. Models numbered 4.6 or lower can return a 400 error if the SDK sends `2026-10-21`, the default API version of its latest release, so keep an earlier SDK version pinned. The client comes in through `using Anthropic.Bedrock;` and is called `AnthropicBedrockClient`.

```csharp
using Anthropic.Bedrock;
using Anthropic.Models.Messages;

AnthropicBedrockClient client = new(
    await AnthropicBedrockCredentialsHelper.FromEnv()
    ?? throw new InvalidOperationException("AWS credentials not configured.")
);

var response = await client.Messages.Create(new MessageCreateParams
{
    Model = "global.anthropic.claude-opus-4-6-v1",
    MaxTokens = 256,
    Messages = [new() { Role = Role.User, Content = "What is a prime number?" }],
});

Console.WriteLine(
    string.Join("", response.Content
        .Select(block => block.Value)
        .OfType<TextBlock>()
        .Select(textBlock => textBlock.Text)));
```